**Is `v1.0` a valid version for a published MCP server?**

`v1.0` may be used as the version string in the `server.json` file of a Model Context Protocol (MCP) server. Its guidance level is "Allowed", which is neither "Recommended" like the semantic version `1.0.0` nor "Prohibited" like the range `^1.2.3`. The MCP Registry (a preview service) classifies this kind of string as a prefixed version.